**I assumed `session.status_running` fires before every model request in Managed Agents. My counter says otherwise. What repeats and what doesn't?**

In Claude Managed Agents (beta), `session.status_running` appears a single time, at the opening of a turn. What repeats is the sequence for each model request. With `agent.message` previews enabled and a turn that completes normally, each request produces:

1. `span.model_request_start`
2. `event_start`
3. The `event_delta` events, one per text fragment
4. The buffered `agent.message`
5. `span.model_request_end`

To count model requests, use the span events instead of the status event. The previewed part of this sequence is interleaved with the connection's other buffered events. When a turn errors or is interrupted, the buffered message might never arrive, although `span.model_request_end` still does.